**Q: I've always treated `anthropic-version` as mandatory and beta headers as extras. Does that hold when I fetch the default Claude Code managed settings?**

For this call it's the other way around. On `GET /v1/organizations/claude_code/managed_settings/rbac_group_default`, which returns the default Claude Code managed settings, `anthropic-version` is an optional string. The `anthropic-beta` header, typed as an array of AnthropicBeta values, is the required one, and it has to include `ce-claude-code-managed-settings-2026-10-06`. Leave it off and the response is `404`.

Sending both is fine:

```bash
-H 'anthropic-version: 2026-10-21' \
-H 'anthropic-beta: ce-claude-code-managed-settings-2026-10-06'
```

The endpoint is part of the Claude Code Managed Settings API, a beta available only to Claude Enterprise organizations.